**When building a product dashboard, I usually pull in whatever data we have and arrange it afterwards. Is that how Anthropic's metrics-review skill would approach it?**

It recommends the reverse order. The metrics-review skill in Anthropic's product-management plugin gives as its first dashboard principle "Start with the question, not the data": ask which decisions the dashboard supports and design backwards from them. The test of a good dashboard is whether it answers "How is the product doing?" at a glance. The skill also calls for a hierarchy of information in which the most important metric is the most visually prominent. The North Star metric sits at the top, L1 metrics (health indicators such as activation and retention) come next, and L2 metrics (the diagnostic ones) are available on drill-down.